**How do I see the Claude Tag settings that are actually in effect for each Slack workspace, including our org-wide defaults?**

Add `include_inherited=true` to the Claude API's beta List Slack Workspaces request. Each workspace's `settings` then holds what applies there once the organization's Slack defaults are taken into account, and every member of `sources` names the settings level that a value comes from. When the parameter is `false` or left out, `settings` holds only what each workspace itself stores.

Plan for one failure mode: with `include_inherited=true`, the request fails with 503 rather than resolve against a settings level that could not be read.

```bash
curl 'https://api.anthropic.com/v1/organizations/claude_tag/slack_workspaces?include_inherited=true' \
    -H 'anthropic-version: 2026-10-21' \
    -H 'anthropic-beta: experimental-claude-tag-2026-10-21' \
    -H "Authorization: Bearer $ANTHROPIC_API_KEY"
```